# Design note: locking channel instructions in Claude Tag

**Starting point.** Claude Tag (Claude in Slack) reads a channel's custom instructions as standing guidance in each session there. By default, any person in the channel who is also a member of the Claude organization can edit them through the **Configure** link in Claude's reply footer.

**The control.** **Channel member edits** decides whether that stays possible. Admin settings show it under **Channels** on the **Advanced** tab of the **Slack** page, of each workspace's page and of each channel's page. It takes one of three values:

- **Inherit** follows the parent scope's setting, such as the workspace above a channel.
- **Allow** lets members edit channel instructions from the Configure link.
- **Block** stops members from changing channel instructions, the channel's default model or its **How Claude participates** setting.

When every scope in the chain inherits, the result is **Allow**.

**Placement.** Setting **Block** on a workspace's page or on the **Slack** page locks channel instructions across every channel beneath it, so the choice doesn't have to be repeated channel by channel.

**Exception.** Channel managers keep their editing rights under **Block**. In a channel assigned to them, they can still use the Configure page to edit instructions, change the default model and change **How Claude participates**.

**A separate boundary.** Members shape how Claude responds in their channel through channel memory, which anyone there writes by telling Claude to remember something. Memory gives them no say over the credentials or repositories Claude has. Those come from bundle configuration, a bundle being the set of access attached to Slack, a workspace or a channel.